One purpose per sheet and a simple first version are the advised starting points when asking Claude for a spreadsheet. A sheet might hold only the Profit & Loss figures, only the metrics or only the charts, and further complexity arrives step by step. This guidance was published on October 15, 2025 in the Claude Cookbook's financial applications notebook, which uses `claude-sonnet-5-5`, among its best practices for the Excel Skill, `xlsx`.